Wen is a freelance developer writing her first Claude Code plugin. The service she connects to signs people in through a browser consent page, and she is staring at the server entry, unsure which login fields to add.

She adds none. A browser consent sign-in of this kind is OAuth, and the authentication reference in the plugin-dev toolkit's mcp-integration skill says an OAuth-enabled MCP (Model Context Protocol) server needs no additional authentication configuration. An entry with a type and a URL is enough:

```json
{
  "service": {
    "type": "sse",
    "url": "https://mcp.example.com/sse"
  }
}
```

The URL here is a placeholder, which Wen replaces with her service's address. The entry can stay this short because Claude Code handles the OAuth 2.0 flow for SSE and HTTP servers itself: it detects that authentication is needed, opens the browser for consent, stores the tokens and refreshes them.